**Tidying the config of a sailing-route assistant**

While cleaning up a passage-planning chatbot for sailors, a developer finds one argument on every Python SDK call and considers deleting it as a leftover version stamp:

```python
betas=["compact-2026-09-04"],
```

It should stay. The value is a Claude Platform beta header, and beta headers give access to experimental features and new model capabilities before those become part of the standard API. This chatbot condenses long voyages' worth of messages without pausing the skipper, which is background compaction: a summary is requested while the conversation continues, then swapped in for the messages it covers. That feature is in beta on select models, and `compact-2026-09-04` is the header it requires. The argument belongs to calls made through `client.beta.messages.create`, the Python SDK's beta Messages method.